The "Claude Rearview Roadmap Review: December 2026" webinar, which Anthropic scheduled for December 17, 2026, was announced with two format elements alongside its look back at shipped changes. One launch was to receive a full demo, shown live and covering how that launch works end to end. The session was also to include 15 minutes of open Q&A.